**Q: My MCP app already has a tool the model can call to read documents, and it works. What would users actually gain if I put the document content in the prompt as a resource?**

They gain a smoother experience. In the Model Context Protocol (MCP), a resource is information that a server exposes so the client can include it directly in a prompt. When you include resource content this way, it becomes part of the initial context, which allows immediate responses about the data.

With the tool approach, the AI model has to make separate tool calls to access the document contents before it can answer from them. With a resource, the content is already in the prompt when the model reads the user's question, so those separate calls are not required.